Marta maintains two internal web services at different hostnames, and both expect Google ID tokens. She wants Claude's sessions to reach both with one saved credential. A `gcp_id_token` entry in the secrets file of Claude Code's self-hosted Agent Proxy fits, because the proxy then creates ID tokens as its own Google Cloud identity.

On claude.ai, she adds a custom connector to a Claude Tag bundle and chooses **GCP workload identity IAP** as the credential type. **Audience** takes the audience that her service expects, and an empty field uses the first host's URL.

Every host gets that single audience. When an entry lists no audiences for a host, the audience must be the host's own URL. So Marta lists the audience in the entry's `audiences` field for each host whose URL differs from it, and for each host that already has audiences listed.